`citations.enabled` on a `search_result` block turns on source attribution for that block in the Claude Messages API, and it is off unless set. The setting is all-or-nothing per request: every search result must have citations enabled, or every one must have them disabled. The rule spans both delivery routes, so a pre-fetched result in a user message and a result returned in a `tool_result` need matching values. In the Python SDK, each `SearchResultBlockParam` gets the same argument, and a mismatch returns an error.

```python
citations={"enabled": True}
```